**Can I detect an already-linked profile up front?**

*My pushed authorization request for Claude Platform OAuth linked billing went through fine, so I assumed there was no link conflict. Then `user_profile_already_linked` showed up later. Can I catch it before redirecting the user?*

No. In the linked billing beta, the pushed authorization request succeeds even when this conflict exists, so its success tells you nothing about it. The error appears later, in one of two places:

- **Redirect URI:** if the person returns to your app, you receive `error=user_profile_already_linked` together with your `state` value.
- **Token endpoint:** if the conflicting connection was made after the approval, the code exchange returns the error.

Your integration therefore needs handling for this code in both the callback and the exchange.